**Q: I've been running a project for two years and I'm stuck. I don't need new ideas. Do I have to start Claude's Scientific Problem Selection skill from the ideation stage to get to the useful part?**

No. The Scientific Problem Selection skill works in two ways: as an end-to-end collaborator across the whole process, from initial ideation through project execution, or for any single step of that process. With a stalled project, you can go straight to the step that navigates decision trees when a project encounters adversity. Someone else might want only the risk assessment through assumption analysis, or only help selecting success metrics. The end-to-end route remains available when you want Claude involved from the first idea onward.